**I've been going through marketplace apps for our team and want exact identifiers. Which tools in the Constant Contact app for Claude have "EmailCampaign" in the name?**

There are three among the 14 tools on Constant Contact's listing in the Claude marketplace:

```
createEmailCampaignUsingPOST
renameEmailCampaignUsingPATCH
updateEmailCampaignActivityUsingPUT
```

Going by the names, the first creates an email campaign, the second renames one, and the third updates an email campaign activity. Each identifier ends in "Using" plus an uppercase suffix: POST for the create tool, PATCH for the rename tool and PUT for the update tool. The third name differs from the other two in that it refers to an "EmailCampaignActivity" instead of the campaign alone. The listing supplies these names without parameter details.